An OAuth authorization server may publish metadata in which `issuer` differs from the URL of that metadata. The MCP Inspector can be told to accept such a mismatch for one server, at the price of a weaker security check. This leniency is off by default and appears in the saved catalog file only once switched on, as the value `true` for `oauth.skipIssuerMetadataValidation`.